# Troubleshooting: a plugin enabled in an `--add-dir` directory doesn't load in Claude Code

**Symptom.** You start Claude Code with `--add-dir`. The added directory has a settings file whose `enabledPlugins` key, the list of plugins that should be on, sets a plugin to `true`. The plugin is missing from the session.

**Cause 1: trust for the directory isn't saved.** Claude Code v2.1.319 and later check whether you trust the added directory. Until that trust is saved, the directory's `extraKnownMarketplaces` entries, which declare plugin marketplaces, are skipped. Interactive terminal sessions also skip its `enabledPlugins` entries set to `true`. The prompt that `--add-dir` shows is a different thing, and answering it saves no trust.

*Fix:* start a session in the directory itself and accept the workspace trust dialog. When no dialog appears, set the trust key yourself. If the directory sits inside a pull request worktree, it can be skipped even once trusted, so give `--add-dir` the copy in your main checkout.

**Cause 2: the setting source for the file is off.** The `--setting-sources` flag chooses which setting sources a session loads. The CLI turns on `user`, `project`, and `local` by default, so look for a flag that narrowed the list.

| File in the added directory that holds the `true` | Sources that must be on |
| :- | :- |
| `.claude/settings.json` | `project` |
| `.claude/settings.local.json` | `project` and `local` |

This command reads neither file in `./shared`:

```shell
claude --setting-sources user --add-dir ./shared
```

*Fix:* widen the list to match the file.

```shell
# the true is in settings.json
claude --setting-sources user,project --add-dir ./shared

# the true is in settings.local.json
claude --setting-sources user,project,local --add-dir ./shared
```